**"Numbers are grounded" (Research Desk rubric, criterion 2)**

"Numbers are grounded" is the second of five criteria used to grade filing analyst agents in the Research Desk, workshop sample code in Anthropic's anthropics/cwc-workshops repository. It requires that revenue, growth and margin figures come from the company's most recent 10-K or 10-Q. Three fields in the scorecard, the JSON file the analyst delivers, identify that SEC filing: `filing_form`, `fiscal_period` and `filing_date`. The figures must be consistent with each other, and the computed ones (growth, margins) must be "arithmetically plausible given the reported values."